**Q: Our team is split. Half want to choose the Claude model first and tune effort afterward; half want to run every model at every effort level. Who's right?**

Both plans have a flaw. Fixing the model at default effort and then tuning effort can't find a stronger model at lower effort, which is frequently the cheapest configuration on the Claude API. Running the full factorial grid does find it, but only by paying for every cell, and most of those cells are in the expensive corner. The recommended method treats model × effort as a single surface and searches it with a staircase walk: a monotone path from the grid's top-left corner that traces the boundary where quality is just acceptable.